**Where the Message object appears in a Claude stream**

A client that streams from the Claude Messages API and wants a Message object, the structure with fields such as `model`, `role` and `usage`, finds one in the `message` field of the event whose type is `message_start`. There is no matching object to read in the stop event for the message. That event holds nothing besides its `type`, whose value is `message_stop`.